An on-call engineer at a logistics company sees only "400" in the log of a script that downloads Claude's finished bulk answers. The script throws away the response body, so he cannot tell one failure from another.

The script calls the Claude API endpoint Retrieve Message Batch results, which streams one JSON line per request in a Message Batch. Its specific error codes, such as `cmek_key_disabled`, are found in the response body as the value of `error.details.error_code`. He reruns the call and inspects the body:

```bash
curl https://api.anthropic.com/v1/messages/batches/$MESSAGE_BATCH_ID/results \
    -H 'anthropic-version: 2026-10-21' \
    -H "Authorization: Bearer $ANTHROPIC_API_KEY"
```

He then changes the script to log `error.details.error_code`. The codes listed for this endpoint are `cmek_key_disabled`, `claude_code_key_creator_not_member` and `organization_on_hold`, all with HTTP status 400. General HTTP errors, which any method can return, remain possible as well.